**Worked example: matching a week's planning to the BusyCal plugin's tools**

The BusyCal plugin for Claude works through BusyCal on a Mac, where it lets a user search events and tasks, see their availability, find open time, and add or update calendar items. Claude does this with tools, the named actions that the plugin provides. The example below follows one user's requests and notes which tool names fit each one.

**Finding a slot.** The user wants to meet a colleague and asks whether Tuesday afternoon is open. The plugin has two tools for this kind of question: `query_availability` and `find_next_available`. The first fits the question about Tuesday, and the second fits a follow-up such as "When am I next free?"

**Adding items.** With a slot chosen, the user asks for the meeting to go on the calendar, which matches `create_event`. A to-do for preparing notes matches `create_task`. The plugin's other two creation tools are `create_natural_language_item` and `duplicate_item`.

**Changing the meeting.** The colleague asks for another day, a request that fits `move_event`. The plugin also offers `update_event` for edits and `delete_event` should the meeting be called off.

**Handling the task.** Putting off the notes fits `defer_task`, and finishing them fits `complete_task`. If the task was marked done by mistake, `uncomplete_task` is the counterpart. The remaining tools for existing tasks are `update_task` and `delete_task`.